**Q: All the Claude 5-series models cache from 512 tokens, correct? I'm about to hardcode that.**

A: Not all of them: Claude Sonnet 5 needs 1,024 tokens. The 512-token minimum cacheable prompt length, the lowest on Claude Platform, covers these models:

- Claude Opus 5.6, Claude Opus 5.5 and Claude Opus 5
- Claude Sonnet 5.6 and Claude Sonnet 5.5
- Claude Haiku 5.5
- Claude Fable 5.2, Claude Fable 5.1 and Claude Fable 5
- Claude Mythos 5.2, Claude Mythos 5.1 and Claude Mythos 5

A lookup keyed on the exact model is safer than a rule based on the version number. An 800-token prompt clears the bar on Claude Sonnet 5.5, yet Claude Sonnet 5 processes it without caching.